Someone who wants a labeled document to pass an AI security server's label rule can aim at the label read itself. In Inference hooks for Claude Enterprise, where file checks are in beta, Anthropic reads Microsoft Purview labels from uploads and reports the outcome in the file frame. Encryption is one way to leave Anthropic unable to read a label, and a file can also be constructed to make the read fail. The first yields `unreadable` in `sensitivity_labels.type` and the second `not_checked`. The file gets past the rule if the rule allows the resulting answer.